When another scanner has handed you a SARIF 2.1.0 file and you want to know which of its findings are real in your code, Claude Code can check them. The same check works on the results of a previous plugin scan, given as its `CLAUDE-SECURITY-<timestamp>/` directory. Use it only on lists whose origin you trust. In the Claude Security plugin, this job is called Vulnerability Triage.